When preparing schemas for Claude Sonnet 5.6, each keyword used with strict tool use or structured outputs deserves a check against JSON Schema itself. Most keywords that JSON Schema doesn't define lead to a 400 error on this model, including ones that Claude Sonnet 5.5 lets through. The fix is to delete the keyword or substitute something standard for it. A typical case to search a codebase for is `nullable`.